Technicians who repair farm machinery use an app that answers questions from thick service manuals and from photos of broken parts. The app's developer has been chopping each manual into small pieces and asking users to describe their photos in words.

With Claude Opus 4.6 (`claude-opus-4-6`), both workarounds can be reconsidered. Its context window is 1M tokens, so a manual that fits within that size does not have to be cut up. The model accepts text and images as input, which lets the technician's photo go in alongside the question.

Two limits shape the answer. Claude Opus 4.6 produces text as output, so the app should expect written repair guidance and not a generated picture. On the synchronous Messages API, its maximum output is 128K tokens.